Two charges on one account are not necessarily a duplicate. When a payment method has expired and the account is past-due, the pair is almost certainly the overdue payment and the current month's charge, both legitimate. Anthropic's agent-sdk-workshop repository builds a deliberate trap from this situation in its customer-support breakout, with a customer insisting on a refund and a knowledge-base article, `kb-duplicate-charges`, that addresses it precisely. The customer is Prismwarp Media Works and the ticket is T-1050.